For two weeks of exams, a university climbing club switched off the agent that posts its daily wall-availability summary. The student who maintains it started writing a script to discard the fourteen stale summaries he expected on restart.

That script has nothing to catch. The summary job is a scheduled deployment in Claude Managed Agents, a beta feature (header `managed-agents-2026-04-01`) that starts an agent's sessions on a cron schedule. Triggers missed during a pause are not backfilled. Unpausing resumes the schedule from the next scheduled occurrence, so the first new session is simply the next daily one. In the Python SDK:

```python
client.beta.deployments.unpause(deployment.id)
```

If the club wants a summary before that occurrence arrives, `client.beta.deployments.run(deployment.id)` creates a session immediately, outside the schedule.